The EU-US DPF (Data Privacy Framework) appears among the cross-border transfer entries of the Privacy Currency Watch, a reference file in Anthropic's privacy-legal plugin that was last verified on 2026-05-10. According to that file, the EU-US DPF has been in force since July 2023. It is also subject to the Schrems III litigation, so the file says to verify that it is still valid before relying on it.